An app that receives Zoom OAuth error 4735 ("Refresh token invalid") may have kept an outdated refresh token. Zoom hands back a fresh refresh token on each refresh and stops accepting the one just used, so failing to store the replacement causes this error. The behavior is called refresh token rotation, and the zoom-oauth skill of the partner-built Zoom plugin for Claude, in the GitHub repository anthropics/knowledge-work-plugins, lists it first among its key learnings.